Jonas runs a two-person app studio and keeps seeing warnings on Claude Code's usage screen. His habit has been to copy each one into a notes file, meaning to work out later where it came from and what to change.

The `/usage` command now does that work for him. Claude Code 2.1.305, released October 20, 2026, improved it so that each warning is a one-line fix that names its source. Jonas types:

```
/usage
```

He reads the fixes and presses `f` to apply them. His business partner works in VS Code and sees the same fixes there, and they also appear in `/doctor`. Running `claude --version` shows whether an installation has reached 2.1.305.